Two people on the same Claude plan can have different versions of memory from chats. A small number of users remain on the older, legacy memory experience, even though Free, Pro, Max, Ultra, Team, and Enterprise plans all have access to the improved version. That improved version is the new memory experience, and no plan is excluded from it.